**Q: Do my Cowork skills and connectors carry over to the Chrome side panel? Also, where's the button for recording a workflow?**

They carry over when the Claude in Chrome side panel runs as a Claude Cowork session. This applies on Max, Ultra, and Team plans, on Pro as the rollout reaches you, and on Enterprise once an admin enables it. Skills, plugins, and connectors behave there the same way they do in Cowork on desktop, and a skill you save in the side panel can be run from any surface.

Recording is the exception. Recorded workflows, where you perform steps yourself so that Claude learns to repeat them, are available only in the classic side panel, so a Cowork side panel does not offer them.